**Which Claude Code connections get 45 seconds before the waiting banner**

Some connections are allowed 45 seconds of silence, up from 20, before Claude Code displays its waiting banner. They are Claude apps gateway sessions, Claude Platform on AWS when `ANTHROPIC_AWS_BASE_URL` is set, and setups where `ANTHROPIC_BASE_URL` points to a host that isn't the Anthropic API, an LLM gateway for example. The longer threshold arrived in v2.1.309. Gateway users who see `Waiting for API response` appear and vanish during Claude's thinking should update to that version or a later one.